Holding the Member or Community Moderator role in the Model Context Protocol (MCP) project does not place a person in the project's steering body. That body brings together the Maintainers, who drive components such as SDKs, the Core Maintainers, who drive overall direction, and the Lead Maintainers, who make final decisions. Together these three groups are called the MCP Steering Group.